Who is allowed to run the setup step that registers each new veterinary clinic with Anthropic? At a company building an appointment-reminder writer, the lead engineer runs it by hand today, and an automated pipeline will take over next month.

That step creates a user profile, the per-customer record on the Claude API whose `uprof_` ID goes on the clinic's requests. The required role depends on who owns the credential.

The engineer is a person, so she needs one of four roles in the organization: developer, admin, owner, or primary owner. The pipeline's service account needs developer or admin, and it can hold that role either in the organization or in the workspace.

In both cases the credential is an access token with the `workspace:developer` scope for the organization serving the clinics, for example from Workload Identity Federation. An Admin API key isn't needed.